**Two kinds of direction in the Privacy Counsel Plugin: a comparison**

The Privacy Counsel Plugin (`privacy-legal`), part of Anthropic's claude-for-legal GitHub repository, meets the question of direction in two places and answers it differently in each.

The first place is contract review. A data processing agreement (DPA) can be a customer DPA or a vendor DPA, and the plugin does not split these into separate tools. One skill, `dpa-review`, is bi-directional and covers both. The direction is auto-detected, or it can be asked about. What changes between the two cases is the aim of the review:

| Document under review | What `dpa-review` aims to do |
|---|---|
| Customer DPA | Defend operational flexibility |
| Vendor DPA | Protect data |

The second place is change over time, and here the plugin uses two tools, one for each direction of change:

| Kind of change | Tool |
|---|---|
| An incoming regulation | Gap analysis, `reg-gap-analysis` |
| Internal practice drift | Policy monitor, `policy-monitor` |

Practice drift means a gap opening between what a team's policy says and what the team does. Gap analysis compares a new regulation against current policy and practice, whereas the policy monitor watches the team's own practice and proposes policy updates.

The policy monitor itself runs in two modes, and they differ in what they need. Its weekly sweep crawls outputs for drift and works only when an outputs folder has been configured, which is done during setup. Its direct-query mode, used for a proposed new practice, works without that folder.

Whichever tool is used, the output is a draft for attorney review and not a legal conclusion.